A project manager is scheduling reviewers and wants to estimate how much text the chapter on tests and measurements will contain. The clinical-trial-protocol skill in Anthropic's anthropics/healthcare repository gives Claude length targets in lines. Section 8, Study Assessments and Procedures, has a target of 800 lines in total. Of those, 100 lines go to Section 8.1, Efficacy Assessments, which describes how the trial's outcomes are measured. That subsection splits into 40 lines for primary endpoint measurement and 60 lines for secondary endpoint measurements. The 60 lines are shared across the 2-5 secondary endpoints, while the 40 lines cover the primary endpoint alone. The manager can plan for a long Section 8 in which efficacy takes up one eighth of the target.